Two Haiku models, `claude-haiku-4-5-20251001` and `claude-haiku-5-5`, can use packaged instructions and resources that load on demand. So can four Sonnet models (`claude-sonnet-4-6`, `claude-sonnet-5`, `claude-sonnet-5-5`, `claude-sonnet-5-6`) and seven Opus models (`claude-opus-4-5-20251101`, `claude-opus-4-6`, `claude-opus-4-7`, `claude-opus-4-8`, `claude-opus-5`, `claude-opus-5-5`, `claude-opus-5-6`). Four Mythos models (`claude-mythos-preview`, `claude-mythos-5`, `claude-mythos-5-1`, `claude-mythos-5-2`) and three Fable models (`claude-fable-5`, `claude-fable-5-1`, `claude-fable-5-2`) complete the set. Together these are the Claude models that support Agent Skills.